**XML-style tags for multiple tasks on one PDF**

XML-style tags such as `<kindergarten_abstract>`, `<moosewood_methods>` and `<homer_results>` let a single Claude API request ask for several outputs from the same PDF. The Claude Cookbook PDF notebook, which sets its model to `claude-sonnet-5-5`, numbers three tasks and names a tag for each. Its example output shows each answer wrapped in the matching tags.

```python
prompt = """
Please do the following:
1. Summarize the abstract at a kindergarten reading level. (In <kindergarten_abstract> tags.)
2. Write the Methods section as a recipe from the Moosewood Cookbook. (In <moosewood_methods> tags.)
3. Compose a short poem epistolizing the results in the style of Homer. (In <homer_results> tags.)
"""
```